**Partial cache survival after a parameter change**

Many developers assume that touching any request parameter throws away everything Claude API prompt caching has stored. The loss is often smaller. Whatever sits earlier than the altered layer remains cached, and only that layer and the ones following it have to be rebuilt. Tool definitions come first, the system prompt second and the conversation messages last. This three-tier arrangement of tools, system and messages caches is called the invalidation hierarchy.